An associate has a call with a founder at two o'clock. He remembers that colleagues have spoken to this company before, but he can't recall what was said, and after the call he will need to record where the deal stands.

His firm uses Affinity, and the Affinity plugin for Claude covers each of these steps. Its listing in the Claude marketplace names three uses. Users can search contacts, companies and deals, which lets him find the founder and the company. They can prepare for meetings using their actual notes and interaction history, so his preparation draws on what the firm has recorded. They can also update records as deals progress, which handles the follow-up. All three work because the plugin brings the firm's Affinity data into Claude.